Sandbox containers are the environment in which Claude's code execution tool does its work. They run server-side, so the code that Claude executes with this tool does not run on the developer's machine. Data in a container is retained for up to 30 days, and the period covers everything processed within the container environment. That scope takes in the files uploaded to it, the artifacts left by execution, and the outputs that the code produces.